A logistics company has a shipment-tracking assistant with one deployment calling the Claude API directly and another running on Google Cloud. Both occasionally stop benefiting from cached prompts, and the developers want a single way to find out why. They also prefer to build on finished features.

Cache diagnostics fits. It compares consecutive requests and identifies where the prompt prefix, meaning the beginning of the prompt that caching reuses, diverged. The feature has stable status, and it is supported as stable on two platforms: the Claude API and Claude Models on Google Cloud (Anthropic managed). The second deployment is covered if it uses that Anthropic-managed offering.

To use it, the developers include a `diagnostics` object on every request. Its `previous_message_id` is `null` on the first turn and the previous response's `id` afterward. The response's `diagnostics` field then describes the first divergence.